**Q: We already have a key with `read:org_audit`. Can it see Safety Cases, ideally for every org in our company?**

It may be able to read them, but for one organization only. On Claude Platform, where the Safety Cases API (in beta, part of the Compliance API) is available, a key with the `read:org_audit` scope can read the Safety Cases and Safety Notices of the organization that the key belongs to. Other organizations' Safety Cases and Safety Notices are out of its reach.

One more condition applies: the key's organization must have a parent organization. If yours has no parent, `read:org_audit` gives no read access to these records. The standard route is a Console Admin API key created while the Safety Cases API is available to your organization.